`/code-review` in Claude Code changed in version 2.1.329. Run with no target, on most models it reviews the whole branch against the default branch, and the release fixed it losing the diff on multi-commit branches. Two forms now stop without reviewing when `gh pr diff` is refused or fails: `/code-review` given a pull request URL, and the fix form:

```
/code-review <pr number> --fix
```